**Passing input into a Claude Code skill**

Typing `/fix-issue 123` can hand Claude the instruction `Fix GitHub issue 123 following our coding standards...`, with the number filled in at invocation. Input of this kind may come from the user or from Claude, as either one is able to supply arguments to a skill. In the `SKILL.md` body, the line is written like this:

```text
Fix GitHub issue $ARGUMENTS following our coding standards.
```

Everything after the skill name lands where the `$ARGUMENTS` placeholder stands.